**Q: What is `aud_tenant`? It came up while I was reading about Claude Managed Agents, and I can't tell whether we need it.**

`aud_tenant` is an account identifier that you, the authorization server operator, assign, such as `acme-prod`. It matters when your customers can have several accounts: give each account an identifier for the customer to set. It applies to workload authorization grants (beta, by request), the JWTs that identify an agent to your token endpoint.

If you use it, three rules follow:

- Reject any grant that lacks `aud_tenant`.
- Confirm that the account it names belongs to the customer identified by `iss`.
- Issue the access token for that account.